**Q: Odd one: on Claude Sonnet 5.6, a user asks for a calculation and says "Number only." My app adds a system-role note right after it, and the arithmetic comes out wrong. Are those connected?**

They can be. Your note is a mid-conversation system message, a `role: "system"` entry appended to `messages[]` in the Claude API. On Claude Sonnet 5.6, placing one directly after a question that requests only a calculation's result can lead the model to skip thinking and return an incorrect answer.

For these questions, move the instruction into the user message and put it ahead of the question:

```json
{"role": "user", "content": [
  {"type": "text", "text": "<instruction>"},
  {"type": "text", "text": "<calculation question> Number only"}
]}
```